`--refresh` and `--release` are two modes of the `/legal-hold` skill in Anthropic's `litigation-legal` plugin. With `--refresh`, Claude captures changes to scope and custodians, drafts the next version of the notice, updates `last_refresh` and `next_refresh`, and flags custodians who have departed. With `--release`, it captures the release date and retention instruction, drafts a release notice, and sets the `released:` field. The skill tells Claude to confirm before writing, showing the user both the draft notice and the log diff.